Residents of an apartment building text a concierge bot built on Claude. The property software's remote server has dozens of tools, and the developer wants only the laundry-room booking tool in play. So far he has been pleading with Claude in the prompt to ignore the rest.

The MCP connector, a beta Messages API feature for remote Model Context Protocol (MCP) servers, controls this in configuration. It can enable all tools, allowlist specific ones, or denylist unwanted ones, and individual tools can have custom settings. The control sits in the `mcp_toolset` entry in `tools`, where per-tool `configs` override `default_config`. An allowlist turns everything off and one tool on:

```json
{
  "type": "mcp_toolset",
  "mcp_server_name": "property",
  "default_config": {"enabled": false},
  "configs": {"book_laundry": {"enabled": true}}
}
```

A denylist leaves `enabled` at its default of `true` and sets it to `false` for the unwanted tools in `configs`.